Running tests, analyzing large datasets, and searching across many documents are the jobs Anthropic points to when it describes where deferring a tool result makes sense. The recommendation holds as long as there is other work for Claude to pick up while those tool calls are in progress. The feature in question is async tools, launched on December 9, 2026.